# Troubleshooting: the Claude Code status line is blank

**Symptom.** A `statusLine` command is configured in settings, but nothing appears at the bottom of Claude Code, where the script's output should be.

**Check the script first.**

- Make it executable: `chmod +x ~/.claude/statusline.sh`.
- Confirm that it writes to stdout. Text sent to stderr is not what the bar displays.
- Run it by hand and see whether it prints anything. A failing script leaves the bar blank.

**Check the folder.** The status line also stays blank in a folder you haven't trusted, until you accept the workspace trust dialog.

**On Windows with Git Bash installed, check the path.** Backslashes in `command` are likely being consumed as escape characters before the script runs. A value like `C:\Users\username\script.mjs` loses its separators and fails with no visible error. Rewrite the path with forward slashes, or begin it with `~`, which expands to your Windows home directory.

**Look for `disableAllHooks`.** When this setting ends up `true` outside managed settings (the settings an organization's administrator controls) after settings precedence applies, Claude Code runs only a `statusLine` defined in managed settings. If none is defined there, the status line is disabled. To turn it back on, delete the setting, or change it to `false` in the file that sets it.

**Ask about `allowManagedHooksOnly`.** An organization that sets this in managed settings causes your custom status line to disappear without warning. In that case the only possible status line is one from a `statusLine` value in those managed settings. Your administrator can tell you whether the setting applies to you.